**Q: Before I try Zoom's Probe SDK diagnostics, do I have to go and get OAuth credentials from the Marketplace like I did for the REST API?**

Not for the core diagnostics. The environment variables hub in the Zoom plugin, a partner-built Claude plugin in the anthropics/knowledge-work-plugins repository, notes: "Probe SDK core diagnostics do not require Zoom OAuth/Marketplace credentials."

The Probe SDK keys that the hub lists are `PROBE_JS_URL`, `PROBE_WASM_URL`, `PROBE_DOMAIN` and `PROBE_CONNECT_TIMEOUT_MS`, and none of them is sourced from Zoom Marketplace. The REST API differs, since it typically uses `ZOOM_CLIENT_ID` and `ZOOM_CLIENT_SECRET` from your app's App Credentials. The note covers the Probe SDK's core diagnostics specifically.